**Question:** We use the Anthropic SDK in Go and Java. Which streaming methods put Claude's reply into the OpenTelemetry span? I assumed any streaming call would, once content recording is enabled.

**Answer:** Enabling content mode (`traces.content_mode` set to `content`, which records prompts and responses, unlike the default `metadata_only`) is necessary but doesn't cover every way of streaming. The stream's `anthropic.messages.create` span carries the model response only if you read it through the method for your language:

- Go: `Messages.NewStreaming()`
- Java: `messages().createStreaming()`
- C#: `Messages.CreateStreaming()`
- PHP: `messages->createStream()`
- Rust: `create_stream(params).accumulate()`
- Other SDK languages, such as Python: `messages.stream()`

Read the stream any other way and the response is missing from the span, even in content mode.